Section 10.1, Informed Consent Process, in Anthropic's clinical-trial-protocol skill (anthropics/life-sciences repository) assigns consent to the principal investigator (PI) or a qualified trained designee. Consent is obtained before any study-specific procedures, in the participant's native language, at an 8th grade reading level and without jargon. The process includes a verbal explanation, a written informed consent form (ICF), time to review it (at least 24 hours if possible), answers to questions, and emphasis on voluntary participation and withdrawal rights.